**Our Claude Desktop deployment talks to a Microsoft Foundry model that's hosted on Azure. I've been asked to map out what gets stored where. Does everything stay on Azure?**

Not everything. With Claude Desktop on third-party (3P) using a Foundry deployment hosted on Azure, Anthropic processes prompts and completions on Azure infrastructure and stores retained content there too. Retained content includes anything Anthropic's safety systems flag for Anthropic to review. A separate category, operational data that holds no prompts or completions, lives on Anthropic's systems outside Azure. Safety classifier scores, identifiers, and usage and billing data are examples. On your map, then, retained conversation content goes on the Azure side, where Anthropic may review flagged items, and operational data goes on the Anthropic side.